**Q: Get Plugin with `organization_id`: when is it a 400 and when a 404?**

On the Claude Plugins API endpoint `GET /v1/organizations/plugins/{plugin_id}`, a 400 points to the format of the value. `organization_id` must be an organization's UUID or its `org_`-prefixed ID, and anything else returns a 400.

A 404 concerns the organization you named. For a `read:org_audit` or `read:compliance_org_data` key created for all of a parent's linked organizations, it occurs when the organization isn't a child of the key's parent, or when the Plugins API isn't available there. The API is for Claude Enterprise only, excluding Claude Platform (Claude Console) organizations and those with HIPAA readiness enabled. Any other key gets a 404 for passing an organization other than its own.